A university course-advisor agent must read the main site plus every department's subdomain. The developer copies one list of addresses into both the network settings and the web tool settings, and department pages never load.

Claude Managed Agents (beta) matches the two lists differently. In a web tool's `allowed_domains`, `example.com` covers the domain and every subdomain. In the environment's `allowed_hosts`, `example.com` matches only itself, not `www.example.com`, while `*.example.com` matches every subdomain but not `example.com`.

An agent that needs a site and all its subdomains gets both forms, as in this Python SDK call:

```python
environment = client.beta.environments.create(
    name="course-advisor",
    config={
        "type": "cloud",
        "networking": {
            "type": "limited",
            "allowed_hosts": ["example.com", "*.example.com"],
        },
    },
)
```

If only a few departments matter, the developer lists exact hosts instead. Each listed host is also open to sandbox code.